At eight in the morning, the office manager of a plumbing supply shop has twenty minutes before the doors open. Some customers are late in paying, some price offers are still unanswered, and some orders are waiting. She needs to know where to start.

The Claude marketplace listing for the Zoho Books plugin includes a feature titled "See what needs your attention today". With Zoho Books connected, a user can ask Claude for a quick rundown of three things: overdue invoices, open quotes, and pending orders. The listing says that the rundown is "ranked by what matters most", so it arrives in order of priority. The office manager would ask for it in the chat and get the ranked rundown from her accounting data, without searching through lists in Zoho Books.